**Troubleshooting: surprises after running `/ship` in Claude Code**

`/ship` opens a pull request or merge request on GitHub, GitLab, Bitbucket, or Azure DevOps, and Claude then keeps working on it in what is called a watch. Three results commonly look wrong afterward.

**Symptom: the title or commit message reads like `Update greet.py and 1 more`.**
*Cause:* this is the fallback that `/ship` uses when Claude can't write a line from the session's conversation, as happens in a session where you never discussed the change.
*Fix:* edit the title and description on your code host. For future changes, run `/ship` in the session where you did the work, or make the commit yourself beforehand on a branch other than the default branch.

**Symptom: `Not in the commit:` lists a file such as `CLAUDE.md` or a GitHub Actions workflow.**
*Cause:* that file was left out of the commit that `/ship` made.
*Fix:* wait until the pull request is open, commit the file on the pull request's branch, and push from your shell:

```shell
git push origin <branch>
```

**Symptom: `git pull` or `git push` asks for an upstream branch.**
*Cause:* `/ship` sets no upstream.
*Fix:* spell out the remote and the branch, as in the command above. Setting an upstream changes git's settings, and that change ends a running watch. `git push -u` and `git branch -u` are both commands that change those settings, so leave them out while you want the watch to continue.